Beta `mcp-client-2026-09-15` addresses a failure in multi-turn use of Claude's MCP connector, the beta feature that calls tools on a remote MCP server. Claude Opus 5.6, Claude Sonnet 5.6, Claude Fable 5.2 and Claude Mythos 5.2 count a change to the server's tools as a history edit, so the next request can return a 400. This beta pins the tool list. It is offered on the Claude API and on Claude Models on Google Cloud (Anthropic managed).